**Are tool use examples and deferred loading mutually exclusive on the Claude API? I remember assuming I had to pick one, so I stripped the examples from everything I deferred.**

You can put them back, because tool use examples work with the tool search tool. The examples live in a tool's `input_examples`, and a tool marked `defer_loading: true` can carry them.

A deferred tool stays out of the context window until Claude discovers it through search. At that point the API expands the tool's `tool_reference` block into the full definition, and it expands the `input_examples` along with it. Claude gets the examples together with the definition, and you write no expansion code. Keep sending the complete definition in the `tools` array on every request, as for any deferred tool.